The handover note for a recycling cooperative's route-planning assistant reads "credential revoked, nothing left to do." The developer inheriting this MCP tunnel in Claude Enterprise wants to know whether that's complete.

Revocation is one of three steps, which are done once for each setup token:

1. An Owner revokes the token under **Setup tokens** on the tunnel's page, if it isn't revoked yet.
2. The developer prints the certificate authority (CA) fingerprint of each install of the tunnel, stopped ones included.
3. The Owner compares those fingerprints with **Certificates** on the tunnel's page.

The last two steps exist because a setup token's holder can add a CA to the tunnel, and revoking the token doesn't remove a CA that it added. A forward proxy's CA isn't expected among the fingerprints. If no setup token was ever created for the tunnel, all three steps are skipped.